Workspace management in the AthenaHQ plugin for Claude lets users create and manage eight kinds of items: prompts, topics, locations, tags, saved views, brand facts, content pillars and tracked URLs. AthenaHQ is a platform for measuring and improving how brands appear across AI answer engines, and the plugin gives authorized users control of their AthenaHQ workspace from Claude.